Three things are due on Friday for Lucía, a school fundraising chair, and her calendar shows them side by side as if they were equal. In her head they aren't: the sponsor renewal decides the year's budget, while the other two could slip. She also prefers short, informal notes to parents.

Claude Duet, a proactive agent, can see deadlines in her connected apps, but only Lucía knows what matters most and how she likes to communicate. It can better help her reach her goals once it knows those preferences, so she should state them. She tells Claude Duet that the sponsor renewal is urgent and why, that the other two items can wait, and how she wants messages to sound. Because Claude Duet has memory, such direction can make it more tailored to her.